Anthropic's clinical-trial-protocol skill, found in the anthropics/healthcare repository, lists seven ways to reach a trial participant who may be lost to follow-up. They are phone calls made multiple times and at different times of day, certified mail, email if the IRB (institutional review board) permits it, text message if permitted, contact with the emergency contact person per consent, a query to site staff or coordinators, and a check of medical records for recent visits.